**Asking Claude a question from Go**

To send a single question such as "What is a quaternion?" to the Claude API from a Go program, turn the text into a user message, choose a model, set `MaxTokens`, and hand everything to a client along with a context. The Anthropic SDK for Go does this in one call, whose method is `client.Messages.New`:

```go
client := anthropic.NewClient() // key from ANTHROPIC_API_KEY
message, err := client.Messages.New(context.TODO(), anthropic.MessageNewParams{
	MaxTokens: 1024,
	Messages: []anthropic.MessageParam{
		anthropic.NewUserMessage(anthropic.NewTextBlock("What is a quaternion?")),
	},
	Model: anthropic.ModelClaudeOpus5_6,
})
```